**An MCP tool failed inside my sandboxed script, but the `catch` block never ran. I thought failed tool calls showed up as transport errors?**

They don't. An MCP tool error arrives as a successful response carrying `isError: true`, not as a transport failure. In programmatic tool calling (code mode), the wrapper functions that the host generates from tool schemas should turn that flag into a thrown exception. Once they do, model-authored code can use ordinary `try`/`catch`:

```typescript
try {
  await ticketing_createIssue({ title: "Error: timeout", priority: "high" });
} catch (err) {
  console.log(`Ticket creation failed: ${err}`);
}
```

Check whether your generated wrappers, such as `ticketing_createIssue` here, inspect `isError` and throw.